**Putting together a QA checklist for our Claude Fable 5.1 agent. Which quirks belong on it?**

Check Claude Fable 5.1 for these behaviors:

- It makes one tool call per turn in agent loops.
- Prose runs long and dense.
- Chat replies have less structure than the content needs.
- Summaries reuse source wording without marking it as a quotation.
- A turn ends early, or asks permission for work already requested.
- Client-side compaction summaries (condensed history) lose constraints, decisions, or exact details.
- Unrequested fixes, extensions, or extra committed test files appear.
- A small change triggers a whole-file rewrite.
- The lead agent idles while subagents run.
- Answers about charts and dense images miss detail.

Existing Claude Fable 5 prompts should still perform well, so adjust prompts only for the items you observe.